A university researcher juggles five analysis projects, and each one downloads packages from the same site. She runs commands in Claude Code's sandbox, which blocks the site, and she has been keeping a note reminding herself to approve it in every project.

The note is unnecessary with the "always allow" choice as it changed in Claude Code 2.1.359, released January 5, 2027. From that version, choosing "always allow" for a site that the sandbox blocked was saved in user settings, so the allowance holds in all of the user's projects. She picks "always allow" once when the sandbox blocks the package site, and her other four projects are covered.

The reach is worth remembering before she chooses: the approval is not confined to the project where she gave it. To see what was saved, she looks in her user settings.